When an external key config is created through `claude.googleapis.com`, the host for Google Cloud (Anthropic managed), the curl request doesn't use `$ANTHROPIC_API_KEY`. A request to `api.anthropic.com` sends `Authorization: Bearer $ANTHROPIC_API_KEY`; the Google Cloud version keeps the Bearer form and substitutes the output of a `gcloud` command:

```bash
-H "Authorization: Bearer $(gcloud auth application-default print-access-token)"
```

The credential that authenticates this call to the beta Create External Key endpoint is therefore a Google access token.